# How an MCP Events client chooses a delivery mode

The Events extension for the Model Context Protocol (MCP), proposed in SEP-3415 (created 2026-10-05, status Final), lets a client subscribe to things that happen in an upstream system. Every event type that a server offers carries a `delivery` list that names the modes it supports: webhook, push or poll. The SEP is a historical record of the design as accepted, and the current MCP specification holds the authoritative requirements.

The SEP's non-normative client SDK guidance has the SDK choose the mode. It first takes the intersection of two sets: the modes in the event type's `delivery` list and the modes that the client is configured to use. From what remains it picks by a fixed preference.

Webhook comes first. It qualifies when the client has set `WebhookConfig` and the server lists webhook for the event type. Latency is low and no persistent connection is occupied.

Push comes second. Besides being listed by the server, it needs a transport that supports streaming, which means stdio, or HTTP when webhook is not configured. Push is also low latency, but a connection has to stay open. The SDK opens a separate `events/stream` for each subscription and sorts incoming notifications by `_meta["io.modelcontextprotocol/subscriptionId"]`. A new subscription means a new stream, and a removed subscription has its stream cancelled. Because HTTP/1.1 spends a TCP connection on every stream, SDKs SHOULD prefer HTTP/2 when many subscriptions are active.

Poll comes last. It requires neither server state nor a persistent connection.

The intersection can be empty. An event type that lists only webhook, requested by a client without `WebhookConfig`, leaves nothing to choose from. The SDK then raises `NoCompatibleDeliveryMode`.